**How do I send Claude Desktop SSH worktrees to `~/worktrees`, and why might it not take effect?**

On the remote machine, add `worktree.location` to `~/.claude/settings.json`. The value must be an absolute path or one that begins with `~/`:

```json
{
  "worktree": {
    "location": "~/worktrees"
  }
}
```

Only the desktop app reads this key, and it needs Claude Desktop v1.44121.0 or later. Two things can override what you set. A **Worktree folder** configured on the SSH connection in Desktop takes precedence over the key. And if your organization restricts which folders sessions may use, Desktop keeps worktrees inside the project. Also confirm you edited the remote machine's user settings, since the key is user scope only.